**With the bash tool, Anthropic runs the shell and cuts off runaway commands, right?**

That's a misunderstanding. The Claude API's bash tool is a client tool, meaning that execution happens in your environment. Claude's part is to determine which command to run, and it sends that choice in a `tool_use` block. The rest belongs to your application:

- **The shell process:** you start it, keep it alive between commands and restart it when needed.
- **The timeout:** you stop commands that hang.
- **The safety checks:** you decide which commands and shell operators are permitted.

After running a command, your code sends the output back in a `tool_result` block. The API is stateless, so nothing about your shell session travels between requests.